Two subcommands of the `claude-api` Agent Skill, `managed-agents-onboard` and `managed-agents-secure`, deal with Claude Managed Agents (beta), Anthropic's hosted surface for stateful agents. The first scaffolds an agent that does not exist yet. The second, found in the copy of the skill bundled with Claude Code, takes an existing agent and compares its settings with the guide "Secure your Managed Agents deployment". That comparison modifies nothing.

```text
/claude-api managed-agents-onboard
```

```text
/claude-api managed-agents-secure
```